A developer building a Model Context Protocol (MCP) server might want to refine instructions before any user encounters them, give users dependable results on each run, fit the wording to the server's particular domain, and let several clients share the same instructions. Those four goals are known as quality control, consistency, specialization and reusability. They are the main benefits of the MCP feature called prompts, through which a server supplies pre-built instructions to clients.